After a failed attempt, setup finally passes for the Claude Enterprise MCP tunnel behind a grocery delivery service's support tools. The developer is about to close the ticket.

A passing setup run still has a follow-up, and which one depends on why setup was rerun. If setup interrupted an install or another procedure, he goes back and finishes it. For example, someone rebuilding a lost Docker Compose `data/` directory creates both containers again after setup passes, unless the switch to a certificate authority (CA) that setup added already did that.

If setup passes and interrupted nothing, he checks whether to switch to a CA that setup added. Setup can add its own CA to the tunnel, and switching to that CA is a separate repair procedure.

The same follow-up applies on Helm, Argo CD and Docker Compose installs.